**`listed.data[0].id` after listing session resources (Python)**

`client.beta.sessions.resources.list(session.id)` returns the resources attached to a Claude Managed Agents (beta) session, such as its mounted GitHub repositories. The entries sit in the result's `data` list. Reading `listed.data[0].id` gives the ID of the first resource, a string that looks like `sesrsc_01ABC...` and is used when updating that resource.

```python
listed = client.beta.sessions.resources.list(session.id)
repo_resource_id = listed.data[0].id
print(repo_resource_id)  # "sesrsc_01ABC..."
```